Checking a change in Hamid's inventory service takes five commands, and only he remembers which environment variables to set first. He keeps the sequence on a sticky note and runs it himself after Claude finishes each task.

For Claude to verify its own work, Claude Academy's AI-native SDLC playbook advises wrapping a check like this in one target. When verification takes a sequence of commands and some environment knowledge, Hamid should put it behind a single command such as `make test` or `npm test`, and that command should exit non-zero on failure.

The second step is to write the commands down for Claude in CLAUDE.md, the file that holds his instructions to it. In its Commands section he lists each command together with an example of a healthy output.